### Searching by regular expression in the Python Agent SDK

To search files for text that matches a regular expression, an agent on the Python Agent SDK uses the `Grep` tool and passes the expression as `pattern`. Everything else is optional. The search can be pointed at one file or directory with `path`, and narrowed by glob pattern with `glob` or by file type with `type`. The form of the result is chosen with `output_mode`: `"files_with_matches"`, `"count"` or `"content"`. Multiline mode is switched on with `multiline`.

```python
{
    "pattern": "def main",
    "path": "/home/dev/project",
    "glob": "*.py",
    "output_mode": "files_with_matches",
}
```